The AskUserQuestion HTML previews demo, a TypeScript branding assistant built on the Claude Agent SDK, does not put a preview on every answer option. Claude includes an HTML preview where one helps, such as color palettes and layout choices, and leaves it out where it would not, such as yes/no questions and plain text picks. The demo's client therefore renders two kinds of card: one with a preview box, and one with only a label and description.